**Which Claude models actually check that my thinking blocks still match the conversation?**

Nine models do, the ones with preserved thinking: Claude Fable 5.2, Claude Mythos 5.2, Claude Mythos 5.1, Claude Opus 5.6, Claude Sonnet 5.6, Claude Fable 5.1, Claude Opus 5.5, Claude Sonnet 5.5, and Claude Haiku 5.5.

What they run is called the prefix check. A thinking block's prefix is everything that came before it: `system`, `tools`, and every earlier message. When you send thinking blocks back to one of these models, the check fails if that content changed after Claude produced a block. The check runs on the Claude API and on some cloud platforms.